Text blocks are the pieces of a Claude API reply that contain the answer, and in Python they have `block.type == "text"`. Since `response.content` is Claude's whole reply and can also include thinking blocks, an app picks out the text blocks and prints `block.text` to show people only the answer:

```python
for block in response.content:
    if block.type == "text":
        print(block.text)
```